**Q: Once my plugin's layout is sorted, I'll need hooks, maybe an MCP server, and eventually I'd like to publish it. Which skills pair with plugin-structure for that?**

The README of the plugin-structure skill, part of the plugin-dev toolkit for Claude Code plugins in anthropics/claude-plugins-official, names three related skills that it works well with. The first is hook-development, for creating plugin hooks. The second is mcp-integration, for integrating MCP (Model Context Protocol) servers. The third is marketplace-publishing, for publishing plugins. The README attaches a condition to two of them: both mcp-integration and marketplace-publishing are marked "(when available)", while hook-development carries no such qualifier.